An operations lead at a trading desk heard that Tres Finance supports 47 exchanges and asks whether that number is still right for the venue she uses. The tres-wallets-upload skill in the TRES Finance plugin for Claude Code does mention 47, but only as the count at the time the skill was written. It tells Claude to always fetch the list live and never hardcode it.

The authoritative list of supported exchanges comes from this GraphQL query, sent through TRES MCP in step EX-1 of the skill's exchange flow:

```graphql
query GetAllValidatedExchanges {
  ledgerFilters {
    allValidatedExchanges {
      id
      displayName
    }
  }
}
```

Each result carries an `id` and a `displayName`. Her venue is supported if it appears in the live response. If `allValidatedExchanges` comes back empty, the skill has Claude inform her and link to https://help.tres.finance.